Where does the Salesforce credential get applied when Claude Tag reads an account or an opportunity? The injection happens outside the sandbox, at the network boundary. An admin enters the client ID and client secret in the Salesforce connect form, and the part of Claude Tag responsible for injecting the credential at that boundary is called the Agent Proxy.